Agent teams, subagents, and project threads are three different things in Claude Code. An agent team is one terminal session that starts teammate sessions for a single task. A subagent runs inside one session, does a side task in its own context window, and returns a summary to that session. Threads in a project (public beta on Pro, Max, Ultra, Team, and Enterprise plans) are whole sessions that Claude starts and that report back to the project conversation. A thread can still use subagents for its own side tasks.